Game developer Anselm made four commits this morning, has a few unsaved-to-git tweaks, and sends a task off with `claude --cloud`. The session starts, but Claude seems unaware of the inventory code he just wrote. Scrolling up in his terminal, he finds a line starting with `Branch inventory-ui is not on GitHub`.

That line, `Branch <name> is not on GitHub`, doesn't stop the Claude Code cloud session. It means that the session began somewhere other than his branch, and it names the place: either a pushed commit from the branch's history or the repository's default branch. Commits that live only on Anselm's machine are absent from the session, and so are his uncommitted changes. To have Claude work from his branch, he pushes it and starts a new session.